**Our rollout script sends SIGTERM, sleeps five seconds, then force-kills. Fine for self-hosted Claude Managed Agents workers that mount memory stores?**

Five seconds is too short. Send SIGTERM and allow at least 30 s before any hard kill. SIGTERM also has to be wired to cancellation in your code, since `EnvironmentWorker` installs no signal handlers of its own.

If the kill lands before teardown, the worker does no cleanup whatsoever. Memory edits that hadn't synced yet are lost, and the store's directory stays behind under `/mnt/memory/`. You must delete that leftover directory before the next session that attaches the same store, because the worker refuses a work item when it finds something already at the store's path.